Fifteen column types are available to a BigQuery table schema according to the bigquery-api skill in anthropics/claude-tag-plugins. Four hold numbers: `INT64`, `FLOAT64`, `NUMERIC` and `BIGNUMERIC`. Four concern dates and times: `DATE`, `DATETIME`, `TIME` and `TIMESTAMP`. The remaining seven are `STRING`, `BOOL`, `BYTES`, `GEOGRAPHY`, `JSON`, `RANGE` and `RECORD`, the last being a struct with nested fields. Whichever applies is written in the `type` key of the schema field in a REST request.